`Algorithm Ed25519 not found` is what Diego's Mac printed when he tried to create a key for the verification file that proves he controls his domain. He is publishing a server to the official MCP Registry (in preview) with HTTP authentication, which relies on a hosted `mcp-registry-auth` file.

The Ed25519 path requires OpenSSL 3.0 or later, and the system LibreSSL on macOS does not support Ed25519 in `genpkey`. Diego installs OpenSSL 3 with `brew install openssl@3` and invokes it explicitly, replacing `openssl` with `/opt/homebrew/opt/openssl@3/bin/openssl` on Apple Silicon or `/usr/local/opt/openssl@3/bin/openssl` on Intel in these commands:

```bash
openssl genpkey -algorithm Ed25519 -out key.pem

PUBLIC_KEY="$(openssl pkey -in key.pem -pubout -outform DER | tail -c 32 | base64)"
echo "v=MCPv1; k=ed25519; p=${PUBLIC_KEY}" > mcp-registry-auth
```

The first command writes the key pair to `key.pem`. The others write the public key into `mcp-registry-auth`, which he then hosts at `/.well-known/mcp-registry-auth`.